Teams on Claude Platform on AWS who want the SDK to retry refusals will find no Claude Mythos version among the supported models. Coverage there spans the Fable family (5.2, 5.1, and 5), the Opus family (5.6, 5.5, and 5), Claude Sonnet 5.6 and 5.5, and Claude Haiku 5.5. The capability is client-side fallback, a beta middleware that is set once on the client and applies to Messages API calls.